A QA lead is writing the supported-browsers page for a community college's online office-hours app and needs minimum versions per feature. The app is built on the Zoom Video SDK for Web. The video-sdk/web skill of the Zoom plugin, partner-built and hosted in Anthropic's knowledge-work-plugins repository, gives these figures.

Video and audio work on Chrome 80+, Firefox 75+, Safari 14+ and Edge 80+. Screen share works on Chrome 80+, Firefox 75+, Safari 15+ and Edge 80+, and in Safari it also requires macOS 15+. Virtual background works on Chrome 80+, Firefox 90+ and Edge 80+, and it is not supported in Safari.

Chrome and Edge therefore need version 80 for all four features. Firefox needs a newer version, 90, for virtual background, and Safari needs version 15 rather than 14 for screen sharing.